**If a parent types out what's printed on the bottle, can Claude Sonnet 4.6 use that, or must the label come from a search?**

A label shared by the person counts. The medication dosing blocks for Claude Sonnet 4.6 and Claude Haiku 4.5, which are system prompt instructions in `<medical_guidance>` tags, accept a child's dose from two places: an official copy of the product's label found with web search, or a label the person supplies. The Claude Sonnet 4.6 block states it this way:

```text
Claude takes a child's dose only from the product's label, either an official copy found with web search or one shared by the person.
```

When the conversation holds neither, both models are told to give no dose and to send the person to a pharmacist or the child's doctor.